An Organization Admin who plans to disable Anthropic Human Review for a Claude Platform workspace on the Data retention page should first check which features the workspace relies on. The review lets a small Anthropic team examine automated safety findings, and some features stop when it is off. One that doesn't work in a workspace with the review off is App Attest.